**Litigation history and counsel checks**

The ip-legal cease-desist skill in Anthropic's claude-for-legal repository includes a quick PACER / Court Listener pass for the counterparty's prior IP litigation, as plaintiff or defendant. Its reasoning is that a repeat litigant or a "DJ-happy" counterparty, one prone to filing declaratory-judgment actions, changes the calculus. Prior cease-and-desist campaigns in the industry are flagged too. A separate item looks for known outside IP counsel, including the firm and lead partner if identifiable from prior filings, and treats "No counsel on file" as itself a data point.